Ten mod ideas written by Claude were the starting point for a plugin that holds risky shell commands in Claude Code. One of them, summed up as "See what a command will touch, before it runs," was then built with Claude in Claude Code, and its test runs and screenshots were made with Claude Sonnet 5. No model is called by the finished mod, which is named Blast Radius.